**Could somebody show me what a simple turn looks like on the Managed Agents stream? I'd like to know where the reply text lives and how the turn wraps up.**

Here is an example from the server-sent events stream of a Claude Managed Agents session (beta, `managed-agents-2026-04-01`), read from `/v1/sessions/$SESSION_ID/events/stream`:

```
event: session.status_running
data: {"type":"session.status_running","id":"sevt_...","processed_at":"..."}

event: agent.message
data: {"type":"agent.message","id":"sevt_...","content":[{"type":"text","text":"I'll review..."}],"processed_at":"..."}

event: session.status_idle
data: {"type":"session.status_idle","id":"sevt_...","stop_reason":{"type":"end_turn"},"processed_at":"..."}
```

The example opens with `session.status_running`. The agent's words arrive in `agent.message`, inside a `content` array of blocks such as `{"type":"text","text":"I'll review..."}`. Last comes `session.status_idle`, which carries `stop_reason`. That field is an object here, `{"type":"end_turn"}`, so your code reads `stop_reason.type` to get the value.